**As the developer, I figured my agent's `allowed_domains` is the final word on what it can search. A colleague says company-level settings count too. Who's right?**

Your colleague. The organization's web search settings, found on the Capabilities page of the Claude Console, apply to `web_search` in Claude Managed Agents sessions. When the organization restricts web search domains, a result reaches the agent only if the organization's restrictions and the agent's per-tool lists both allow it. Listing `arxiv.org` in your agent's `allowed_domains` won't surface that site if the organization's restrictions exclude it.

An administrator can also disable web search on that page. In that case each `web_search` call returns an error result to the agent, and the session keeps running.